# Output schemas in the Python MCP SDK

A tool on a Model Context Protocol (MCP) server is a function that a language model can call. A tool can also have an output schema, which tells clients what shape of data to expect back. In the Python MCP SDK (2.4.0 or higher, on Python 3.11 or higher), Pydantic `BaseModel` classes supply these schemas. The MCP weather server tutorial defines `Alerts` for its `get_alerts` tool and `Forecast` for its `get_forecast` tool, and the SDK turns each class into that tool's output schema.

```python
class Period(BaseModel):
    """One period of a forecast."""

    name: str = Field(description="Label for the period, e.g. Tonight or Tuesday")
    temperature: int = Field(description="Forecast temperature")
    temperature_unit: str = Field(description="Unit of the temperature, F or C")
    wind_speed: str = Field(description="Wind speed, e.g. 10 to 15 mph")
    wind_direction: str = Field(description="Wind direction as a compass point")
    detailed_forecast: str = Field(description="Prose description of the period")


class Forecast(BaseModel):
    """The forecast for a location."""

    latitude: float = Field(description="Latitude the forecast is for")
    longitude: float = Field(description="Longitude the forecast is for")
    periods: list[Period] = Field(description="The forecast periods, soonest first")
```

Every field carries a `description`, which explains that field to whoever reads the schema. A reader learns from it that `temperature_unit` is F or C, and that the nearest period comes first in `periods`.

What the tool returns decides what its text looks like. When a tool returns the Pydantic model alone, the model's JSON is sent as the text. When it returns a `CallToolResult`, the SDK's result object, it can send hand-formatted text next to the structured content. The weather tools take the second route, so their signatures have to name the Pydantic model as well. The return type `Annotated[CallToolResult, Forecast]` states two things: the tool builds its own `CallToolResult`, and `Forecast` describes the structured content inside it. The alerts tool uses `Annotated[CallToolResult, Alerts]` in the same way.